A JSON object whose `type` is `"workspace_member"` and that also holds `user_id`, `workspace_id` and `workspace_role` describes one User's membership in one Workspace. Those four fields make up the sample body returned with status 200 by the Claude API for `GET /v1/organizations/workspaces/{workspace_id}/members/{user_id}`, the beta endpoint known as Get Workspace Member.